`inference.headers` is a map of header name to value that a self-hosted Claude Managed Agents server adds to every model call. It has no default and no environment variable, so it can be written only in the YAML settings file. Put quotes around every fixed value. An unquoted value that YAML reads as something other than text, such as `true` or `0042`, makes the server refuse to start. These entries of the map, with header names of your choosing, are quoted correctly:

```yaml
x-team-code: "0042"
x-internal: "true"
```